**Which answer wins when hooks disagree about an MCP input request**

One hook fills in an MCP server's form with `accept`, another returns `cancel`, and a third declines. Claude Code resolves this conflict in favor of the decline, which takes precedence over both of the other answers. A single declining hook is enough, even when another hook accepted the same request. This precedence applies to Claude Code Elicitation hooks, which handle mid-task requests for user input from MCP servers, whenever several of them match one request.